An explicitly requested profile is treated more strongly by the Anthropic SDK than one found by default. When a name is given and `<config_dir>/configs/<name>.json` exists, that configuration file ranks third among credential sources, ahead of the Workload Identity Federation environment variables. When the named file is absent, the SDK reports an error and goes no further down its list. The name comes from `ANTHROPIC_PROFILE`. The profile found by default ranks fifth and last. It is called the active profile, and it is taken from `<config_dir>/active_config`, with a profile named `default` as the fallback.